The answers that survive a client-side summary or cut stay visible to Claude even when their reasoning cannot be kept. Take a research agent on Claude Sonnet 5.6, a model with preserved thinking, that replaces early turns with its own notes and retains the final three. The thinking in those three no longer passes the Claude API's prefix check, since the messages ahead of it are gone. Whether the agent deletes that thinking or sends `"drop_block"`, Claude reads the three turns minus their thinking.